**The block goes through while the thinking does not**

Break a condition for retained thinking in a `claude-sonnet-5-6` conversation, and the Claude API still takes the compaction block on subsequent requests. The casualty is the thinking in the turns after the block, and the problem appears on the first later request that includes it. Trouble can also arrive earlier, on the compaction request itself (beta header `compact-2026-09-04`): it runs the prefix check on any thinking it contains, and an edited message or an altered `system` or `tools` can make that check fail. The handling of such a mismatch is set by `prefix_mismatch_behavior`.